`stop_details` and `usage.iterations` are the two response fields to read when a Claude API request using server-side fallback (the beta that retries refusals on another model) still ends in a refusal. Together they point to the cause. Look first for a `fallback_message` entry, since that is the likeliest explanation: a fallback model did run, and it declined as well. The fix in that case is to rephrase the request.